Every time a program director signs in to his agency's Claude for Government web portal, he arrives at the screens for running his organization, yet today he only wants to see how much of his personal allowance is left. He was about to ask a colleague where those pages had gone. Because he is an organization owner in Claude for Government, signing in takes him to the organization admin area rather than to the Account portal, which is where a person views their own account details, usage limits, and sessions. His own pages are always one step away: he scrolls to the page footer and selects **Switch to user view**. The link is available to organization owners at any time.